"Not found" is a message that might show briefly during the sign-in redirect for Claude Platform on AWS, and you can dismiss it. Two other setup symptoms need only patience. The **Sign-up in progress** banner has no progress bar and stays static for the few minutes that AWS spends provisioning the account. The Usage page in the Claude Console may show no data right after your first API call, since usage data can take a few minutes to appear.